**Can one MCP implementation handle several versions at once?**

A developer may want a single Model Context Protocol (MCP) server to accept requests written for different protocol versions, or a single client to work with servers that support different versions. MCP version `2026-07-28` permits both. Its rule on version negotiation says that supporting more than one protocol version at the same time is something clients and servers MAY do, which leaves the choice to each implementation.